"What If the Scaler Built This" is a plugin listed in the Claude marketplace on claude.com. Its author is credited as Lex from SigmaStudioz. The plugin includes a single skill, whose name repeats the plugin's title in lowercase with hyphens: what-if-the-scaler-built-this. According to the listing, the plugin's subject is changing the scale of a plan before committing to it.